**Is Anthropic's Access Transparency log a proprietary format, or will standard tooling read it?**

*We have experience with tile-based logs and would prefer not to write a parser from scratch.*

The Access Transparency transparency log (beta, read through the Claude Compliance API) follows [C2SP tlog-tiles](https://c2sp.org/tlog-tiles), an open specification. Under it, a log is served as signed checkpoints, which commit to the log's contents, together with static, cacheable tiles holding hashes and entries. Clients can download those hashes and calculate every proof on their own. Because Anthropic's log uses this format, tools written for the standard are able to parse its checkpoints, its tiles, and its proofs.